The cold-start interview in the commercial-legal plugin of Anthropic's claude-for-legal repository lists positions a team may take on the last three AI/ML training rights dimensions. For opt-out scope and durability, it can require an opt-out that covers all AI uses and survives renewals and terms-of-service updates. For output ownership, it can require that the customer owns outputs, or accept vendor retention of outputs as training examples. For the downstream regulatory chain, it can require the vendor to surface EU AI Act, FTC §5 and state AI law exposure.